Programmatic tool calling, or PTC, is hosted by the code execution container on the Claude API. Claude writes a script in which tools are invoked as functions. Each time the script calls a tool, the container pauses while the call is executed, and the result goes back to the running code. The tool being called may be client-side (executed by the developer's harness) or server-side (executed on Anthropic infrastructure).